Stability sometimes matters more than speed in a tool-using application on Claude Platform. Claude's latest models run independent tool calls simultaneously without being asked, and parallel bash commands can even bottleneck system performance. How aggressive this is can be adjusted from the prompt. Telling Claude to execute its operations sequentially, leaving brief pauses between steps for the sake of stability, is the prompt for reducing parallel execution.